A student works through a semester project with Claude Code in conversations that last all afternoon. The screen flickers while output streams in, and he has started restarting sessions early out of worry about memory use.

Fullscreen rendering in Claude Code addresses both complaints: it reduces flicker and keeps memory flat in long conversations. It is a research preview. Setting the environment variable `CLAUDE_CODE_NO_FLICKER` to `1` enables it:

```bash
export CLAUDE_CODE_NO_FLICKER=1
claude
```

He can also switch from inside a session by typing `/tui fullscreen`. One interaction matters if he later edits his settings: `CLAUDE_CODE_NO_FLICKER` overrides the `tui` setting, so a forgotten `export` line in his shell profile wins over whatever `tui` says.